**Q: I've got Zoom RTMS signing working for meetings and now I'm adding webinars. I swap in `webinar_uuid` for the ID in the signature message, correct?**

That's a mistake. Webinars use `meeting_uuid`, the same field as meetings, and the RTMS guide in the partner-built Zoom plugin for Claude flags this as important: webinars use `meeting_uuid`, not `webinar_uuid`. The product that differs is Video SDK, whose sessions use `session_id`. That ID sits in the middle of the message that you sign with HMAC-SHA256 for the RTMS WebSocket handshakes. To cover meetings, webinars and Video SDK with one code path, take whichever ID the webhook payload holds:

```javascript
const idValue = payload.meeting_uuid || payload.session_id;
const message = `${clientId},${idValue},${streamId}`;
```